Karim's release job turns green whenever the check on his team's plugin zip comes back with status 200. Last week it turned green for a zip whose `marketplace.json` was broken.

The job calls Validate Plugin Marketplace Archive (`POST /v1/organizations/plugin_marketplaces/validate_archive` in the Claude API), which tests whether a marketplace would synchronize into claude.ai. An archive that cannot be read as a marketplace is reported, not refused, so the endpoint can return HTTP 200 with `"valid": false`. The status alone does not mean that the marketplace passed.

Karim changes the job to read the `valid` field of the JSON report. It is true when `marketplace.json` is well-formed and no plugin would be skipped, and warnings never make it false. Claude Enterprise organizations can call the endpoint; Claude Platform (Claude Console) organizations and organizations with HIPAA readiness enabled cannot.